**Q: If I haven't picked a format, does cash-flow-snapshot just hand me the forecast page as a markdown file?**

No. The cash-flow-snapshot skill in Anthropic's small-business plugin never defaults to a markdown file. Claude checks the `Output preference` stored in the owner's `## Business context` block, and the default is a visual artifact, an HTML page in the house style. The "best for skill" preference gets the same artifact. On that page the 30/60/90-day nets are stat tiles with the confidence range as each tile's context line, transaction detail is a table, and a small header panel holds the sources and opening balance. Each risk carries a status pill: critical for a projected shortfall, warn for late-payer and thin-data flags.